**The Cloud Storage service agent in an EFS setup**

The Cloud Storage service agent is an account that belongs to your own Google Cloud project. In customer-owned storage for Enterprise Frontier Safeguards (EFS, in beta on Claude Platform), it uses the bucket's encryption key. If domain-restricted sharing is on, meaning that IAM grants go only to your organization's members, allow this agent in addition to Anthropic's seven service accounts. Its address has this form, with your project's number replacing `123456789012`:

```text
service-123456789012@gs-project-accounts.iam.gserviceaccount.com
```